Two features of a chess-coaching app share one Claude assistant. Casual game reviews only need to name it, while the graded practice course must run against the exact revision its authors tested. In Claude Managed Agents, the assistant is an agent, a reusable and versioned object, and each run is a session. The Anthropic Go SDK type `anthropic.BetaSessionNewParamsAgentUnion` covers both needs in the session's `Agent` field.

`OfString` takes only the agent ID, which suits the game reviews:

```go
Agent: anthropic.BetaSessionNewParamsAgentUnion{OfString: anthropic.String(agentID)},
```

The typed `OfBetaManagedAgentsAgent` variant is for a specific version, which suits the course:

```go
Agent: anthropic.BetaSessionNewParamsAgentUnion{
    OfBetaManagedAgentsAgent: &anthropic.BetaManagedAgentsAgentParams{
        ID:      agentID,
        Version: anthropic.Int(testedVersion),
    },
},
```

The field name depends on the SDK release. Go SDK 2.16.0 and earlier call it `OfBetaManagedAgentsAgents`, with a trailing "s", so a project on one of those releases writes that name.